`federation_issuers` and `federation_rules` are sibling path segments directly under `/v1/organizations/` in the Claude Admin API, and they hold the two workload identity federation (WIF) resources. The Python SDK arranges them differently, placing both beneath a single `federation` accessor. Each offers `create`, `list` and `archive`, and each needs an `org:admin` OAuth bearer token because API keys are refused.

```python
client.beta.organization.federation.issuers  # /v1/organizations/federation_issuers
client.beta.organization.federation.rules    # /v1/organizations/federation_rules
```